The resume thesis of Anthropic's Claude Code Migration Kit got an unplanned test in Run 2, the C → Rust port of tinyexpr on 2026-06-11. The repository was relocated mid-run because of a workstation security policy on freshly built binaries. A brand-new session then resumed correctly at "Step 5, one failing test" from disk state alone. The kit's RUN-NOTES.md files this as a side receipt and describes it as the resume thesis proven under harsher conditions than planned.